**Q: I don't really want to study agent code. I'd like Claude to operate a computer, but with guardrails and with me staying involved. Is the computer-use-best-practices quickstart the right thing, or is there something else?**

There is something else. The computer-use-best-practices quickstart in anthropics/claude-quickstarts is a teaching scaffold, and its README warns that its agent has no safeguards against uploading sensitive screenshots, deleting data or operating applications. For people who want computer-use functionality with built-in safeguards and user-in-the-loop controls, the README points to Cowork, linked at https://claude.ai/downloads. Cowork is the option that README recommends for your case, while the quickstart serves developers who want to read and modify a reference implementation.